**Worked example: describing a recipe connector in the Claude directory portal**

A small company runs a remote MCP server for its recipe service and submits it to the Claude Connectors Directory at claude.ai/directory/manage. Its author drafts answers for five of the portal's steps.

*Listing.* The server name, "Pantry Recipes", sits far below the 100-character cap. The one-liner must fit in 200 characters and the description in 2,000. The author picks two categories, within the permitted one to five, then adds the documentation URL, privacy policy URL, support contact and icon. The team agrees on the URL slug before entering it, because a slug is permanent once published.

*Use cases.* The primary uses are searching recipes and saving them to a collection. Under what users need before connecting (accounts, plans or other setup), the author writes that a Pantry account is required. Searching reads data and saving writes it, so the read-or-write answer is both.

*Company.* This step takes the company name, its website, and a primary contact for review updates.

*Data handling.* The portal asks who is behind the underlying API: the submitter, a partner whose API is proxied with permission, or a third party the submitter doesn't control. The company built the API, so it is their own. Two more questions ask whether the connector handles personal health data or sponsored content, and the author answers no to each.

*Compliance.* Seven policy acknowledgments appear: the directory guidelines, first-party API usage, financial transactions, AI media generation, prompt injection, conversation data collection, and public documentation. The recipe tools move no money and generate no media, yet the author completes those two as well, since all seven are required.